At an architecture firm, a developer wants a report of the cloud sessions that two particular designers ran inside one project. She adds both a project filter and a person filter to a single request, names two organizations for good measure, and gets a 400 back.

The Claude Compliance API lists cloud-run (remote) sessions at `GET /v1/compliance/apps/sessions/remote`, and its `project_ids[]` filter carries two rules. It cannot appear together with `user_ids[]`, and the request must include exactly one `organization_ids[]` value. Breaking either rule returns a 400 `invalid_request_error` with one of these messages:

```text
project_ids[] cannot be combined with user_ids[].
project_ids[] requires exactly one organization_ids[] value.
```

To keep the project filter, she removes `user_ids[]` and sends a single `organization_ids[]` value. Covering the second organization's projects takes a separate request that names only that organization.